**Forms with printed labels and handwritten answers**

*We process report forms where the labels are printed but people fill them in by pen, with checkboxes too. Can Claude read both kinds of text?*

Yes. Claude can transcribe documents that mix typed and handwritten text, a combination common in insurance and report forms. The Claude Cookbook transcription notebook, set to `claude-opus-5-5`, sends an image of a vehicle incident report form with the prompt "Transcribe this form exactly." The recorded output includes the headings, the filled-in values and the blank lines, and it marks checked boxes as ■ and unchecked boxes as □. Two lines from it:

```
Full Name: John Doe Address: 123 Main St
Was anyone injured? □ Yes ■ No
```